**Q: Is `billing_policy` supported in the Anthropic Ruby SDK? Which billing errors came with it?**

Version 2.10.0 of the Anthropic Ruby SDK, released on 2026-11-17, added support for the `billing_policy` request parameter. That support was in beta.

Several error codes arrived in the same release: `contract_spend_limit_reached` on messages, `user_profile_billing_not_authorized`, and a set of codes for linked billing refusals. Version 2.10.0 also added webhook events for external key failure and recovery. To use `billing_policy` or work with these additions from Ruby, install 2.10.0 or later, and keep in mind that the parameter shipped as a beta feature.